**Chatty question, sorry: I asked Claude Sonnet 5 to fix the date format in one field and it left the identical problem in the next field alone. I figured it would get the hint. Is that a weakness?**

It's literal instruction following, and it is characteristic of Claude Sonnet 5, especially at lower effort levels. The model reads a prompt for what it explicitly says. An instruction about one item is not quietly extended to other items, and requests you never made are not inferred. What you gain is precision. This behavior generally performs better in API use cases built on carefully tuned prompts, in structured extraction, and in pipelines where predictable behavior matters. In your case, ask for the fix on every date field if that is what you want.